`~~email` and `~~office suite` are category placeholders in the Operations plugin of Anthropic's knowledge-work-plugins repository, each standing for the tool a user connects. The `~~email` category includes two MCP servers, Gmail and Microsoft 365, and has no other options listed. The `~~office suite` category includes Microsoft 365, and Google Workspace is given as another option.